**I'm new to enterprise IT sales. What was so painful about producing a quote at World Wide Technology before they brought in Claude?**

The work was manual and specific to each customer. At World Wide Technology (WWT), the sales operations team owns quoting, and before Claude even a routine quote took one of its advisors 20 to 30 minutes to assemble from supplier platforms and WWT's own systems. Anthropic's case study notes that every manual step was another chance for an error to reach the customer. Greg Schloemann, VP in WWT's AI Transformation Office, described selling hardware and software solutions to the largest accounts as "very complex and very customized when you're dealing with Fortune 100 customers."